Each spot on a bioinformatician's slide is described by a row of fractions, and his collaborator asks for one plain label per spot instead. The fractions are DestVI cell type proportions, kept in columns named `prop_` plus the cell type. In Anthropic's Bio-Research plugin (repository anthropics/knowledge-work-plugins), the scvi-tools skill's spatial reference solves this by assigning a dominant cell type. Calling `idxmax(axis=1)` across the proportion columns picks the column with the highest value for each spot. Because that yields names like `prop_Tumor`, `.str.replace('prop_', '')` strips the prefix, and the label is stored in `obs['dominant_type']`.

```python
prop_cols = [f'prop_{ct}' for ct in cell_types]
adata_spatial.obs['dominant_type'] = adata_spatial.obs[prop_cols].idxmax(axis=1)
adata_spatial.obs['dominant_type'] = adata_spatial.obs['dominant_type'].str.replace('prop_', '')
```